Enterprise Frontier Safeguards (EFS) affects how Cyber Verification Program access is turned on for a linked cloud account, which is a cloud account that an organization has proved it administers so that Anthropic programs can apply to its Claude usage there. With EFS, some platforms need different steps. Read Use the Cyber Verification Program with Enterprise Frontier Safeguards before turning on access.